While writing a retry for a board-game rulebook generator, a developer wonders how much of the request may be edited. claude-fable-5 has refused partway through, a handoff token is available, and he would like to adjust more than the model name.

On Claude Platform, Resumable Messages (beta header `resumption-2026-10-08`) borrows its answer from the fallback credit rules. Apart from `resumption`, a retry on another model can change the same fields that a fallback credit retry can change. They appear in the fallback credit table "Fields that must match", in two rows: "Can change" and "Can be removed, not added".

This holds whether the other model takes over the turn or starts it again. The retry still needs the token in `resumption.token`, a `model` that a fallback credit retry allows, no `fallbacks`, and delivery within 5 minutes.